Running device checks with the Zoom Probe SDK begins with one `Prober` object, imported from `@zoom/probesdk` and instantiated only once:

```javascript
import { Prober } from "@zoom/probesdk";

const prober = new Prober();
```

These lines open a JavaScript example found in Anthropic's GitHub repository knowledge-work-plugins. It belongs to a partner-built Claude plugin for planning, building and debugging Zoom integrations, known as the Zoom plugin, where the probe-sdk skill carries it under the title "Diagnostic Page Pattern".